**Q: How should I write a package's `__init__.py` in anthropics/anthropic-sdk-python?**

Import each public name explicitly. The repository's CLAUDE.md accepts two forms, and both are in use. You can list the name in `__all__`, or re-export it like this:

```python
from ._client import Foo as Foo
```

The purpose is to make the public surface visible in review, and the guide says not to add star imports. For deciding what belongs in the file, the rule is to re-export what users see: every type that appears in a public signature is re-exported, while internal helpers are kept out of the public package.